**My shell profile has exported `ANTHROPIC_API_KEY` forever. If I add `ANTHROPIC_AUTH_TOKEN` for an IP allowlist change, the token takes priority, right?**

The key takes priority. The SDK and the `ant` CLI read an access token from `ANTHROPIC_AUTH_TOKEN` or a key from `ANTHROPIC_API_KEY`, and when both variables are set they send the key.

That matters for the IP allowlist Admin API (beta) in a Claude Console organization, where replacing the list is done with an access token. With your profile as it is, the write would go out with the key instead. Clear the variable in that session before running your Python SDK script or the CLI:

```bash
unset ANTHROPIC_API_KEY
```

With only `ANTHROPIC_AUTH_TOKEN` left, the token is the credential that gets sent.